# How to Run a Bond Portfolio Review with `/review-fi-portfolio`

This guide covers the inputs to `/review-fi-portfolio`, a command of the partner-built LSEG Financial Analytics Plugin in the anthropics/financial-services repository, and two of the calculations that follow.

**Write the arguments.** The command's argument hint has this pattern:

```
<ISIN1,ISIN2,...> [scenario e.g. +100bp]
```

Bond identifiers come first, separated by commas. A rate scenario may follow, and the square brackets mark it as optional. The unit "bp" stands for basis points, each one a hundredth of a percentage point.

**Decide which optional inputs to give.** Identifiers are the one thing you must supply, and they can be ISINs, CUSIPs or RICs. The other three inputs each have a fallback:

- Without position sizes or weights, the bonds are treated as equally weighted.
- Without a specific scenario such as "+100bp", the standard grid applies.
- Without a valuation date, today's date is used.

**Expect a pricing call covering all the bonds.** The command directs Claude to pass all the identifiers to the `bond_price` tool. From the result, Claude takes each bond's clean and dirty price, yield, duration, convexity, currency and DV01 (the change in value for a one basis point move in rates). Those figures roll up into four portfolio numbers: weighted yield, weighted duration, total DV01 and total market value.

**Read the stress test.** Later in the workflow, Claude is instructed to call `yieldbook_scenario` with seven rate shifts: -200bp, -100bp, -50bp, 0bp, +50bp, +100bp and +200bp. It is also told to identify the bonds that contribute most to the portfolio's upside and downside risk.